Two tools, `analytics_query` and `analytics_describe_schema`, make up the tool list of a Claude plugin for asking about AI agent activity across an organization's endpoints. They belong to Origin, whose Claude marketplace listing says that Origin Analytics connects Claude to live endpoint telemetry through a typed analytics graph.